To save a few minutes, a developer at a landscaping firm plans to bounce the pods the instant the upgrade command is launched. The cluster hosts the connection from Claude Enterprise to the crew scheduler, and its address is being corrected.

A restart is required, but it comes last. The Helm upgrade that reruns setup for a Claude Enterprise MCP tunnel with a setup-issued server certificate doesn't always replace the pods. Before restarting, three conditions must hold: setup has passed, any rollout has ended, and this listing shows no `Terminating` pod:

```bash
kubectl -n mcp-tunnel get pods -l app.kubernetes.io/component=gateway
```

Only then run the final Helm step of the domain or ID correction:

```bash
kubectl -n mcp-tunnel rollout restart deployment/mcp-tunnel
```

If the install has another name, use it in place of `mcp-tunnel`. A test with a tool call follows.